**Did the gateway's required header go out?**

A gateway or proxy sitting between your terminal and the Claude API may require a particular HTTP header. With the latest version of the `ant` CLI, you supply that header as a `Name: value` line in the environment variable `ANTHROPIC_CUSTOM_HEADERS`. To confirm what was actually sent, rerun the command with `--debug` and read the request headers on stderr.

```bash
ANTHROPIC_CUSTOM_HEADERS="X-Environment: staging" ant models list --debug
```

One platform is excluded: custom headers are not available on Claude Models on Google Cloud (Anthropic managed), because `ant` disregards the variable on it.